**Q: I wrote a Go helper that accepts `*pagination.PageCursor[...]`. It works for my organization's external keys, but it won't compile with the API key list. Don't all of these list calls return the same page type?**

They don't. In the Anthropic Go SDK, the beta method `client.Beta.Organization.APIKeys.List` calls GET /v1/organizations/api_keys and returns `*pagination.Page[anthropic.BetaAPIKey]`, which is a different type from `PageCursor`. It takes a context and an `anthropic.BetaOrganizationAPIKeyListParams` value.

The `List` methods for external keys, federation issuers, federation rules and federation rule workspaces, all under `client.Beta.Organization`, return `*pagination.PageCursor[...]`. Your helper matches those four, and the API key list needs separate handling.

```go
// query is an anthropic.BetaOrganizationAPIKeyListParams
var page *pagination.Page[anthropic.BetaAPIKey]
page, err = client.Beta.Organization.APIKeys.List(ctx, query)
```